**A bash command ran in my Claude Managed Agents sandbox and my client never got a chance to approve it. Bug?**

Probably not; check the tool's `permission_policy`. In Claude Managed Agents (beta), this per-tool setting takes `always_allow`, `always_ask` or `auto`. Under `auto`, the server evaluates each call, and a call that it evaluates as safe runs without reaching your client. Your code therefore can't count on seeing every bash command or file operation under that policy.

To review each built-in tool call, as a `PreToolUse` or `PostToolUse` hook could in the Claude Agent SDK, set `permission_policy: always_ask` on the tool. For the calls that pause for your approval, your client answers by sending a `user.tool_confirmation` event.